A fifth-grade teacher's lesson has students split a recipe that uses fractional cups. For her struggling group, she considers swapping in a plain problem with whole numbers and wonders whether that still counts as the same lesson.

Rule R6, called invisible modifications, in the math reference of Anthropic's `k12-lesson-differentiation` skill says it does not. The story, context and core problem stay the same across levels, and only the supports differ. Worksheet scaffolds, teacher conferring supports and extension prompt depth may vary. The problem context, the core question and the structural challenge the standard targets must not.

Numbers stay the same by default. Claude may change them for the Below tier only if the mathematical structure is fully preserved and the key challenge remains; the rule's own example is that fractions are not converted to whole numbers. Her group keeps the recipe and the fractions.